**I gave the TRES skill a transaction hash and there were no invoice suggestions. What happens next, and how wide does it search?**

The tres-invoice-bill-matching skill (TRES Finance plugin for Claude Code) moves to its fallback, which it uses when there are zero invoice suggestions and always for bills. Claude queries `erpInvoices` for an inflow or `erpBills` for an outflow. The amount filter is a window of ±20% around the sub-transaction's fiat value. The date filter covers the 60 days up to the transaction:

```
dateCreated_Range = [tx.timestamp − 60d, tx.timestamp]
```

The window looks only backward because the skill holds that bills and invoices are issued at or before the payment, never after, so future-dated ones are ignored.